**Exact path to the specs for the MCP auth extensions?**

Look in the `specification/stable` directory of the modelcontextprotocol/ext-auth GitHub repository:

https://github.com/modelcontextprotocol/ext-auth/tree/main/specification/stable

That directory specifies both official Model Context Protocol (MCP) authorization extensions. One is OAuth Client Credentials, which covers machine-to-machine authentication with the OAuth 2.0 client credentials flow. The other is Enterprise-Managed Authorization, which covers employee access to MCP servers through an organization's identity provider. The ext-auth repository also contains source code and reference implementations for these extensions, which you can read alongside the specifications.